**The Finance plugin for Claude Cowork**

The Finance plugin for Claude Cowork streamlines finance and accounting workflows. Its range runs from journal entries and reconciliation to financial statements and variance analysis, and it helps speed up audit prep and month-end close. The plugin ships with skills meant as a starting point: `/sox-testing`, which generates SOX sample selections, testing workpapers and control assessments, along with other close and compliance skills.